**Q: I'm subscribed to a child thread's stream in a multiagent Claude Managed Agents session and never see `session.usage`. Am I dropping events?**

A: You aren't. Child threads' own streams do not carry `session.usage`, the event that snapshots the session's cumulative usage and cost. It shows up in two places, the session stream and the session's events list:

```
GET /v1/sessions/{id}/events/stream
GET /v1/sessions/{id}/events
```

Reading the session stream pays off when a session has a budget. As the session pauses at its cap, `session.usage` always arrives immediately before `session.status_idle` with `stop_reason: budget_reached`. A stream reader therefore already has the final cost of the work that hit the cap and needs no extra fetch.